**Q: Beginner here. I send product photos to Claude Haiku 4.5 and plan to try Claude Sonnet 5.6. Does anything change for pictures?**

Yes, the limits for each image go up, and large images use more tokens. Two limits apply: the length of the image's long edge in pixels, and the number of visual tokens for the image.

| Limit per image | Claude Haiku 4.5, Sonnet 4.6, Sonnet 4.5, Sonnet 4 | Claude Sonnet 5.6 |
| --- | --- | --- |
| Long edge | 1,568 pixels | 2,576 pixels |
| Visual tokens | 1,568 | 4,784 |

For a sense of scale, a 2,000×1,500 image uses about 2.5 times as many tokens on Claude Sonnet 5.6 as on those older models. Include that in your cost estimate if your photos are large.